Elena shared the link to a Claude Academy completion badge on a forum and now wants that badge gone. She searches the Your learning page for a remove button and finds none.

Learners can't yet delete a completion badge on their own. Elena needs to open the support messenger in the corner of the Claude Academy page and ask support to delete it for her.

Two consequences matter before she sends the message. The deletion is permanent, and the link she posted, along with any other copy of it, will stop working. Her progress in the course is unaffected, though. If she later wants proof of completion again, she can claim a new badge, which comes with a new link.